Tomás wiped his laptop and lost the file that held the secret for his team's chatbot key. He still has the key's ID and access to an Admin API key, so he plans to ask Anthropic's API to read the secret back to him.

The plan will not work. The Admin API's Retrieve API Key endpoint, `GET /v1/organizations/api_keys/{api_key_id}`, returns information about a key but never returns the key's secret value. The example response shows only a truncated fragment:

```json
"partial_key_hint": "sk-ant-api03-R2D...igAA"
```

The middle of the value is replaced by three dots, so the full secret cannot be recovered from it. Tomás can still use the endpoint to read details such as the key's name and status. For a working secret, he can create his own API key on the API keys page in the Claude Console.